Family-history research piles up text quickly. A genealogy agent reads census transcriptions and parish indexes for hours, so its author wrote a function that trims old tool results out of the history before each request. On Claude Fable 5.2, the Messages API now rejects those trimmed requests.

Claude Fable 5.2 uses preserved thinking, and changing an earlier message invalidates the thinking blocks that follow it. By default, the Messages API rejects a request in that state.

Claude Platform offers two ways to shorten the history without this error. One is context editing. The other is compaction, on the condition that it keeps no earlier turns after the summary. The author replaces the home-made trimming function with one of these and otherwise leaves the history append-only, which keeps the cache hit rate high and drops no thinking.